**Sizing up a migration before touching the repository**

A developer inherits the backend of a meal delivery app that calls Claude Sonnet 5.5 through the Claude API in dozens of places. His manager asks how much work an upgrade to Claude Sonnet 5.6 would be. He has begun searching files by hand and wants a list of problems without any changes to the code yet.

Claude can run that check. He gives it this command:

```text
/claude-api list what breaks moving to claude-sonnet-5-6. Don’t edit code.
```

The command names the target model ID, `claude-sonnet-5-6`, asks for a list of what would break and tells Claude to leave the code unedited.

Changes that can break code written for Claude Sonnet 5.5 include thinking that can't be disabled, responses that start with thinking blocks and rejected nonstandard schema keywords. When ready to update, he follows the Claude Sonnet 5.6 migration guide.